`write:claude_tag` is the scope that lets an Enterprise Admin API key make changes through the Claude Tag API, which is in beta and available to Claude Enterprise organizations only. A key with this scope can widen Claude's network access in two ways: it can allow hosts, and it can delete block entries, the Bundle rules that refuse requests to a host. Any block entry that isn't read-only can be deleted, regardless of who added it. Limit who holds such a key.